**How likely is the tool call? Steering Claude Opus 5.6 without forcing it**

Forced tool use is unavailable on Claude Opus 5.6: `tool_choice` types `any` and `tool` return a 400 error. What remains is a combination of settings and wording that asks for the call and a code path for when it doesn't come.

*The setting.* Use `tool_choice` of type `auto`, together with strict tool use or structured outputs.

*The wording.* The prompt now carries the instruction that the parameter used to carry. In the Python SDK, a Claude Opus 5 request with `tool_choice={"type": "tool", "name": "get_weather"}` and the question "What is the weather in Paris?" changes these arguments:

```python
model="claude-opus-5-6",
tools=[{**tool, "strict": True} for tool in tools],
tool_choice={"type": "auto"},
messages=[
    {
        "role": "user",
        "content": "What is the weather in Paris? Use the get_weather tool.",
    }
],
```

*The limit on strictness.* Copied as written, the `tools` line turns on strict mode for every tool. Production code should be narrower. A tool qualifies when it is a custom tool and its `input_schema` (`inputSchema` in Java and PHP, `InputSchema` in C# and Go) stays within the JSON Schema limitations, for instance by setting `additionalProperties: false` on every object. Strip nonstandard schema keywords as well, and plan for output that fails the schema.

*The fallback.* Even a prompt that names the tool gives no guarantee. Claude Opus 5.6 might reply without calling it, so the code that reads the response has to cope when no `tool_use` block is present.